Marcus, a backend developer, has spent an hour rereading his test code because the build summary says it failed. He finds nothing wrong and asks what he is missing.

The example test-failures triage reference in Anthropic's On-Call Kit addresses this in its fourth first check, "Read one failure honestly." It says to pull the full log of one representative failure from the log store, not just the summary line. The stated reason is that infrastructure failures constantly masquerade as test failures. It names three: OOM (out of memory), timeouts and image pulls. For Marcus, the step is to choose one typical failing run, retrieve its entire log, and see whether the test failed or the environment did. The file is a worked example whose content is fictional and meant to be replaced with a team's own.